**Q: A colleague says `inference_geo` works on Google Cloud, another says it doesn't. Who's right? We use the Google managed Claude offering.**

Both can be right, because there are two offerings. On yours, Claude Models on Google Cloud (Google managed), `inference_geo` is not applicable. The inference region there is determined by the endpoint URL or inference profile, so the location follows from how you address the model and not from a request field. Amazon Bedrock works the same way.

Your first colleague may be thinking of Claude Models on Google Cloud (Anthropic managed). That offering does support `inference_geo`, the Messages API parameter that selects `"global"` or `"us"` inference per request on Claude 4.6 and later models. The first-party Claude API and Claude Platform on AWS support it too.